`CLAUDE_CODE_ENABLE_TELEMETRY` and the `OTEL_LOG_*` variables are examples of OpenTelemetry variables that Claude Code 2.1.282 began ignoring when they appear in project or local settings. The change covers variables that turn on export, set the export endpoint, or capture content. That release also added a startup notice and new entries in `/status` and `claude doctor`, which list the telemetry variables in a project's settings files that were ignored or that turned telemetry off.